Importing is how an existing GitHub Actions issuer comes under the Anthropic Terraform provider. If your organization on the Claude API already has one, don't create another `anthropic_federation_issuer`; import the current issuer and set `name` in the resource block to the name it already has. One restriction applies afterward. When the issuer backs a federation rule with the `org:admin` scope, make any later change to that issuer in the Claude Console.